**Q: We block the Sentry hosts at our firewall to stop Claude Desktop's crash reports. That still does the job, doesn't it?**

Not anymore. Claude Desktop v18.19841.1 (2026-12-01) made a breaking change for third-party (3P) deployments: crash and error reports moved from Sentry to claude.ai. Blocking the Sentry hosts no longer stops them.

What to do depends on the outcome that you want:

- To stop the reports, set `disableEssentialTelemetry` to `true`.
- To keep the reports, allow `claude.ai`.

You can remove the Sentry hosts once every device has updated, so leave those entries in place while some computers still run an earlier version.